A fund's operating partner oversees several portfolio companies, each reporting its financials in its own layout. He has three requests for Claude: put the companies' reporting on a common footing, work out one quick growth figure, and look at a data pack that a colleague has already finished. He wonders which of these suit the datapack-builder skill in Anthropic's Investment Banking plugin.

Only the first does. The skill's description names four uses: M&A due diligence, private equity analysis, investment committee materials, and standardizing financial reporting across portfolio companies. It also names two exclusions: "Do not use for simple financial calculations or working with already-completed data packs." The single growth figure is a simple financial calculation, and the colleague's workbook is an already-completed data pack, so both fall outside the skill's intended use.